After reading a draft policy fix, a solo in-house lawyer at a startup isn't sure whether to push it forward, dig deeper or hold off.

The Policy Redraft Memo from the `policy-redraft` skill, in the regulatory-legal plugin of Anthropic's claude-for-legal repository, closes with five options. Apply and get sign-off means he reviews, circulates it to the policy owner and takes it through approval, then reports back so the gap can be marked closed. Get more info covers a change needing more grounding, such as a citation verified or a threshold checked. Escalate to the owner or general counsel (GC) applies if the redraft exceeds the policy owner's authority, and Claude offers to draft a short escalation. Watch and wait adds a revisit note to the gap tracker when the rule's status is uncertain or the owner is unavailable. The fifth option is something else, which he describes.